**Connecting a service on an Enterprise-verified domain from an outside Claude account**

An Enterprise organization can verify its email domain and allow services on that domain to be connected only to its own Claude accounts. Trying to add such a service as a connector from another Claude account is then refused. The connection has to be made from a Claude account inside the organization, and the admin is the contact for anyone who lacks one. Claude signals this situation with the text "This corporate identity belongs to an Enterprise that manages access through their own Claude account."